Disk usage keeps creeping up on the server behind a brewery's batch-planning agent, and a developer finds old note folders there. Are they the only copy, and who should clean them up?

The folders sit under `/mnt/memory/` and are working copies of memory stores in a Claude Managed Agents self-hosted sandbox. Anthropic keeps hosting the stores themselves, with version history. The local copy is yours for the session's duration. The worker deletes it on teardown, but a killed worker leaves it behind, so the brewery needs its own cleanup for that case. Permissions and isolation between sessions that share a filesystem are also its responsibility.

These copies come from `EnvironmentWorker` (Python, TypeScript, Go); the `ant` CLI worker doesn't mount stores. Self-hosted sessions on Claude Platform on AWS or Claude Models on Google Cloud (Anthropic managed) can't use memory stores.